**Q: We want no "Always allow" for MCP tools in ordinary use of Claude Desktop on 3P, but scheduled tasks shouldn't ask on every run. Is it all or nothing?**

You can have both by combining two managed-configuration keys. Turn off `mcpPersistentAlwaysAllowEnabled` (boolean, since 1.24012.9), which removes the persistent approval options. Then set `mcpScheduledTaskApprovalLifetimeDays` (integer 0–3,650, since 2.7032.0) to 1 or more. That limit brings the persistent option back for scheduled tasks only. With a value of `7`, for example, a scheduled task reuses its approval for seven days before asking again. With `0` or no value, scheduled tasks reuse no approvals while the first key is off. In Code, hooks and user or project allow rules still apply.